A bike-repair shop's support chat, built in PHP, serves many customers through one shared Claude client. The developer wants each traced request labelled with the chat it belongs to, and has been thinking of constructing a fresh client for every customer just to attach that label.

The Anthropic PHP SDK lets an OpenTelemetry conversation ID be set for a single call. It goes in that call's request options, as `conversationId` under the `openTelemetry` key, so the shared client can stay:

```php
$message = $client->messages->create(
    maxTokens: 1024,
    messages: [['role' => 'user', 'content' => 'Hello, Claude']],
    model: 'claude-opus-5-6',
    requestOptions: ['openTelemetry' => ['conversationId' => 'conv_42']],
);
```

This request to `claude-opus-5-6` carries the ID `conv_42`. The chat code substitutes its own identifier on each call, and an OpenTelemetry tracer provider must already be registered before the first call to be traced.